**I'm new to Claude plugins and just came across one called Equity Research. What kinds of tasks am I supposed to give it?**

The marketplace listing for Claude's Equity Research plugin names four uses: Earnings Analysis, Initiating Coverage, Idea Generation, and Morning Note. Each comes with one sample prompt. The Earnings Analysis sample compares AAPL's results with consensus estimates. Under Initiating Coverage, the request is for a report on Shopify with a bull/bear framework. Idea Generation is shown with a screen for high-conviction investment ideas in the enterprise software sector, and the Morning Note sample asks for a summary of overnight developments and key catalysts.